An ID beginning `claude_gen_file_` marks a generated file that the Claude Compliance API cannot delete on its own. Such IDs appear in a chat message's `generated_files` array next to the other form, `claude_file_...`. They remain usable for reading: the generated-file endpoints (`/v1/compliance/apps/chats/generated-files/*`) accept them for content and metadata. The file endpoints (`/v1/compliance/apps/chats/files/*`) reject them with a 400 `invalid_request_error`.